**Why a vim remap in project settings has no effect in Claude Code**

A repository you check out cannot change what your keystrokes do in Claude Code's vim INSERT mode. If a mapping like `jj` to Escape sits in the project's `.claude/settings.json` or `.claude/settings.local.json`, Claude Code disregards it. To have the mapping apply, supply it through your user settings file, the `--settings` flag, or managed settings, which are the only sources honored for `vimInsertModeRemaps`.